A litigation manager oversees two disputes about stolen customer lists, one in New York and one in Massachusetts, and hopes to reuse a single checklist. The trade secret misappropriation template in the claim-chart skill of Anthropic's claude-for-legal repository, which draws its baseline from the DTSA (18 U.S.C. § 1836) and UTSA § 1, carries a jurisdiction caveat that cuts against this.

According to the template, the UTSA is adopted in most states but not in New York, which follows the common-law Restatement of Torts § 757 approach, or in Massachusetts, which has MUTSA. It adds that the DTSA requires an interstate nexus, and that preemption of related common-law tort claims varies. She confirms the controlling law for each matter separately, checks the interstate nexus for any DTSA count, reviews whether related tort counts are preempted, and records the modifications on each chart's `_elements` sheet.